**Q: I write fiction prompts for Claude and keep hearing that I should give it steps. What would that look like for a story about someone discovering a hidden talent?**

These are called process steps: specific steps that make Claude think through options before it writes the final response. A prompt for that story can list four of them:

```text
Write a short story about a character who discovers a hidden talent.

1. Brainstorm 3 talents that would create dramatic tension
2. Pick the most interesting talent
3. Outline a pivotal scene that reveals the talent
4. Brainstorm 3 supporting character types that could increase the impact of this discovery
```

Steps 1 and 4 have Claude generate three options each, step 2 has it select a talent, and step 3 has it plan the revealing scene.